An application built on the Zoom Video SDK for Web gets its client, tears it down and reads the SDK version through the top-level `ZoomVideo` module. Because the `VideoClient` is a singleton, one call either creates it or hands back the existing one, and that call is `createClient()`. Destroying the instance returns a `Promise<void>` and is done with `destroyClient()`. The version is exposed as a string named `VERSION`, according to the Zoom plugin's reference in Anthropic's knowledge-work-plugins repository.

```typescript
ZoomVideo.createClient();   // VideoClient
ZoomVideo.destroyClient();  // Promise<void>
ZoomVideo.VERSION;          // string
```